"N files, ~X MB" is the form in which `/claude-api build-eval`, a claude-api skill workflow, quotes the size of a recommended eval commit, and "M files, ~Y MB" is the matching quote for the commit that includes transcripts. Both come from actual counts. Files and bytes under `.claude/hillclimb/<flow>/` are tallied once without `traces/` and once with it, and the runner and input files are added from wherever they are stored.